**As an admin: will users' optional org plugins be re-enabled after Claude Desktop's automatic copy? One of our marketplaces is a git repo.**

In Claude Desktop on third-party (3P), the automatic copy from an earlier third-party configuration turns back on the optional organization plugins that a user had on, depending on where they come from. Plugins qualify if they come from your organization's plugins directory, or from a marketplace hosted at the address of your gateway or bootstrap server.

A git repository counts as another kind of marketplace. Plugins from those are turned on again only with Claude Desktop 2.42304.0 or later, and only if you offer the marketplace from the same repository or URL as before. Keep the git repository's address unchanged to meet that condition.